Five of six calls in a landscaping company's monthly Claude adoption summary succeed. The sixth, added yesterday and using the same key, returns a 404 with this body:

```json
{"error": {"type": "not_found_error", "message": "Not found"}}
```

The developer suspects his key, but this response from the Claude Compliance API cannot settle that. An unauthenticated request and a request to a nonexistent path get an identical status, type and message. No resource ID plays a part, so even a list endpoint such as `GET /v1/compliance/activities` can return it.

He should first confirm that the key travels in `x-api-key` and starts with `sk-ant-api01-` or `sk-ant-admin01-`. With header and key correct and only one path failing, the next step is to compare that path with the Compliance API reference. The Security posture and transparency log endpoints have their own causes for a bare `Not found`.